**I already import the messages namespace. Anything extra for batches?**

*My C# service calls Claude with `using Anthropic;` and `using Anthropic.Models.Messages;` at the top. I'm moving some of the work to the Message Batches API and figured those two lines would cover it. Do they?*

Add one more, the batch-specific namespace `Anthropic.Models.Messages.Batches`. A program that creates a batch, polls it and reads the results starts like this:

```csharp
using System;
using System.Linq;
using System.Threading.Tasks;
using Anthropic;
using Anthropic.Models.Messages;
using Anthropic.Models.Messages.Batches;

AnthropicClient client = new();
```

The three `System` imports support console output, LINQ filtering of content blocks and `Task.Delay` in the polling loop. Client setup in the Anthropic C# SDK is the single line `AnthropicClient client = new();`, and the batch methods are reached through `client.Messages.Batches`.